**Q: Exit codes feel blunt. Can a Claude Code hook tell Claude why it refused something, or change a tool call before it runs?**

Yes, by returning structured JSON, which gives a hook more control than its exit code alone. The fields include:

- `decision`, which takes approve, block, allow or deny.
- `reason`, an explanation that is shown to Claude.
- `continue`, used by Stop hooks (which fire when Claude finishes responding) to force Claude to keep working.
- `updatedInput`, which modifies tool parameters before execution.

For your two cases, `reason` carries the explanation to Claude and `updatedInput` rewrites the tool's parameters. When a hook exits with code 0, Claude Code either processes its stdout for JSON or adds it to context.